Generating JWT (JSON Web Token) signatures for Zoom's SDKs is covered by two separate official samples, one per SDK. When the signature is for the Video SDK, the matching repository is `videosdk-auth-endpoint-sample`. When it is for the Meeting SDK, the one to use is `meetingsdk-auth-endpoint-sample`. Zoom hosts both under github.com/zoom, and the Zoom plugin in Anthropic's knowledge-work-plugins repository names them in its curated list of official samples.